**When is it safe to start polling an MCP task?**

*So I fire off a task-augmented request and immediately want to call `tasks/get`. But what if the server hasn't set the task up yet? Do I just sleep for a second and hope?*

No guessing is needed. Under SEP-1686, the Model Context Protocol Tasks proposal created 2025-10-20, a receiver that creates a task sends a `notifications/tasks/created` notification, which signals that the task is ready for polling. Waiting for it lets the requestor, your side in this case, begin `tasks/get` calls without the race condition in which the task might not yet exist on the receiver. SEP-1686 preserves the design of the experimental tasks feature in the `2025-11-25` specification. The draft specification moves tasks into the `io.modelcontextprotocol/tasks` extension (SEP-2663).